# Design note: a refusal counter for sessions with async tools

**Goal.** Count refusals in Claude Managed Agents (beta) sessions that use async tools, where the agent's tools run inside scripts that can stay open after a turn stops.

**Data available.** Refusals appear on idle events only, in `stop_details` (`stopDetails` in Java and PHP, `StopDetails` in C# and Go). After a stop, and if no message comes, a thread goes idle once each script has ended or needs an answer. An error that comes as the thread starts to run again is the exception to that timing.

**Which idle event to expect.** With a call waiting on you, the stop reason is `requires_action`. With no script open, it is the stop's own reason (`budget_reached` and `retries_exhausted` are examples for other stops), but after a refusal it can be `end_turn`.

| Idle event after a refusal | Refusal in `stop_details` |
| --- | --- |
| `requires_action` | Yes, even without a category or explanation |
| `end_turn` | Only if the refusal gave a category or an explanation |

**Undercounting.** The counter will miss some refusals:

- While a script is working there is no idle event, so nothing reports the refusal yet.
- If the agent reads a message before the thread idles, no event reports it.
- An `end_turn` event omits a refusal that came with neither category nor explanation.

**Overcounting.** One refusal can be repeated on later idle events until the next model request. Incrementing on every idle event that mentions a refusal inflates the total.

**Decision.** The counter reads `stop_details` on idle events whatever their stop reason, treats repeats before the next model request as one refusal, and is labeled as a lower bound.